Exporting a Zoom whiteboard spans two families of classic OAuth scopes. Checking whether an export has been generated and downloading it are associated with `whiteboard_content:read` or `whiteboard_content:read:admin`. Starting the export is separate: the Zoom plugin for Claude in anthropics/knowledge-work-plugins lists the Create whiteboard export API under `whiteboard_export:write` for the user's own export data and under `whiteboard_export:write:admin` for the account's export data.